**Q: I'm building a chat UI on the Claude Agent SDK and want a sidebar of past conversations, with rename and "branch from this chat" buttons. Do I have to write my own parser for the transcript files?**

No. The Claude Cookbook at platform.claude.com/cookbook has a March 2026 recipe by Qing Wang called "Building a session browser" that covers this case. It works with Claude Agent SDK sessions stored on disk and shows five operations on them: listing, reading, renaming, tagging, and forking. Those operations are used to build a conversation history sidebar, and the recipe does so without writing a transcript parser. Your rename button corresponds to renaming a session, and your branch button corresponds to forking one.